**Q: Our organization's policy hides Anthropic-managed environments. Will users still see them when they choose an environment for a project in Claude Desktop?**

Not with the change made in Claude Desktop v1.21459.0 (2026-07-14). That release changed the projects environment picker in third-party (3P) deployments to respect an organization policy that hides Anthropic-managed environments. The behavior depends on your organization having such a policy: the picker follows it. If someone on a 3P deployment reports seeing Anthropic-managed environments in the projects picker despite the policy, compare their app version with v1.21459.0, the release in which the picker started honoring it.